**Searching the Console for an Enterprise analytics credential**

*I've clicked all over the Claude Console looking for a way to mint a key for the Claude Enterprise Analytics API. Where is it hiding?*

It isn't in the Console. The Claude Enterprise Analytics API takes an Analytics API key, and that key is created in claude.ai. Technically it is an Enterprise Admin API key that has been given the `read:analytics` scope.

Check your role before you go looking, too. Only the primary owner of the Claude Enterprise organization can turn on the Analytics API and create Analytics API keys, so anyone else has to ask that person to do both.